**Q: Why do people say agents on the Claude API need strict mode? Mine runs fine most of the time without it.**

A reliable agentic system needs guaranteed schema conformance, and "most of the time" is not a guarantee. When a tool isn't strict, Claude might send a value of an incompatible type, such as the string `"2"` where your function expects the number `2`. It might also leave out a field that you marked as required. Either mistake can break the function and cause a runtime error.

Strict tool use closes that gap on supported models such as `claude-opus-5-6` and `claude-sonnet-5-6`. Set `strict: true` on the tool definition, and the parameters are guaranteed to be type-safe whenever the response's stop reason is `tool_use`.